A developer in a city permitting office hears that her team may try an AI assistant for coding. Her first question is practical: where would it run, and what code would it work on?

Claude Code, Anthropic's agentic coding tool, runs in the developer's terminal. It works directly on the repository in front of the developer, which in her case would be the permitting code she already has open. Anthropic describes this arrangement as terminal-based, repo-local deployment.

As an agentic tool, Claude Code takes on engineering work with several steps. Anthropic's webinar "Claude Code for State and Local Governments" lists examples such as explaining an undocumented system and generating missing tests, and it shows the tool live on a real benefits app.